**Q: Lots of our GoHighLevel records have no email or phone. Does the Contact Manager plugin work out the missing values by itself?**

It finds the gaps, but the values come from you. In the Contact Manager for GoHighLevel plugin from MakeBox AI, the `fill-empty-fields` skill looks for GoHighLevel contacts with missing or broken data, meaning no email, phone, name, city or owner. It then fills in values that the person gives, and it does so after approval. The skill's description says to use it for requests such as asking who has no email or phone, so that question is a natural place to begin before supplying the missing details.